# Decision guide: does your Claude API telemetry destination need `traces.endpoint_url`?

A telemetry destination, registered through the beta Claude API endpoint `POST /v1/organizations/telemetry_destinations`, has two URL fields. Which ones you set depends on the path where your OpenTelemetry collector accepts traces.

**The collector listens on `/v1/traces`, with or without a prefix.** Set only `endpoint_url`, the base URL. A prefix such as `/otlp` belongs in it, while `/v1/traces` does not, because the API appends that path at delivery time.

**The collector listens on some other path.** Set `traces.endpoint_url` to the full URL as well. The API posts traces to it exactly as written and adds nothing. It follows the rules of the base URL, including the 2,048-character limit, with the difference that any path is allowed.

```json
{
  "endpoint_url": "https://gateway.example.com",
  "workspaces": { "type": "all" },
  "traces": { "endpoint_url": "https://gateway.example.com/ingest/spans" }
}
```

**Traces should go to a different host.** `traces.endpoint_url` can't do that, since its scheme, host and port must match those of `endpoint_url`.

**The collector redirects from `/v1/traces` to its real path.** Don't rely on it. Redirects are never followed, and a single 3xx answer disables the destination at once with reason `redirect`. Register the real path directly.

**The collector later moves to the standard path.** Send an update with `traces.endpoint_url` set to `null`. That removes the URL, and traces go to `endpoint_url` plus `/v1/traces` again. On create, `null` simply means the same as omitting the field. An update that changes only this URL keeps the registered headers.